**Anatomy of a Slash Command: `/research` in the Research Agent Demo**

Anthropic's claude-agent-sdk-demos repository on GitHub includes a multi-agent research system in its `research-agent` folder. One of that demo's slash commands, `/research <topic>`, is defined in a single Markdown file, `research-agent/.claude/commands/research.md`. The file has two parts: a block of YAML frontmatter, which is the metadata between the two `---` lines at the top, and a prompt written in ordinary Markdown.

The frontmatter and the first line of the prompt read as follows:

```markdown
---
description: Start a focused research session on any topic
argument-hint: "<topic>"
---

Research the following topic thoroughly: $ARGUMENTS
```

Two keys appear in the frontmatter. The `description` key states what the command is for, and the `argument-hint` key names the one thing the user supplies, a topic. In the prompt, `$ARGUMENTS` is the placeholder that stands for whatever topic accompanies the command.

Below that opening line comes a heading called Research Strategy, with five numbered steps in this order:

1. Break Down the Topic
2. Parallel Research
3. Source Quality
4. Output Requirements
5. Synthesis

A separate list titled Quality Standards follows the fifth step and ends the file.

The first step shapes the work that comes after it. Claude is told to identify 2-4 key subtopics or angles to investigate and to "Ensure comprehensive coverage without redundancy." That instruction has two sides: the chosen angles should together cover the topic, and they should not repeat one another.